A value such as `300401` on an Open Cybersecurity Schema Framework (OCSF) event results from multiplying `class_uid` (`3004`) by 100 and adding `activity_id` (`1`). That formula produces `type_uid` for each Security posture activity mapped from the Anthropic Compliance API. Each such event also states its schema release and origin with fixed values: `1.6.0` in `metadata.version`, `Anthropic` in `metadata.product.vendor_name`, and `Compliance API` in `metadata.product.name`.